Graduate students use a literature-review assistant that loads dozens of papers into a cached prompt and asks Claude for a lengthy synthesis. Its maintainer expected the continuation of a paused review to read those papers from the cache. On the longest reviews, the continuation shows a fresh cache write.

Timing explains it. The assistant uses Resumable Messages, the beta feature for continuing a paused turn with a resuming request, together with a 5-minute prompt cache. A long response can outlast that cache: it expires while the response is still running. The resuming request then writes the prompt to the cache again, and this counts as a cache write.

When estimating the cost of long reviews, the maintainer should allow for that repeated write instead of assuming that every resuming request gets a cache read.